**`claude agents --json --all` as a polling interface**

`claude agents --json` is the supported interface for reading Claude Code session state from outside Claude Code. Typical callers are a status bar, a scheduler, or another Claude session that supervises background work. For polling, include `--all`, because that form keeps listing sessions after their process has exited:

```bash
claude agents --json --all
```

From each entry, read `state`, `status` and `waitingFor`. The command is part of agent view, which is in research preview.